**Q: What would have ruled a model out for Prosper Global's community feedback work?**

Two things, according to Nayid Orozco, AI Solutions and Delivery Manager at the humanitarian organization Prosper Global. For CARM, its Community Accountability Reporting Mechanism, he said: "What would have disqualified a model was any ambiguity on data use, or any sign that it would confidently invent things on sensitive content." CARM reports can include safeguarding concerns and complaints about staff conduct. The team checked Claude directly before continuing with it. "We tested by running real cases through it and checking the output, not by taking it on trust," Orozco explained.